A translation bureau hands book-length manuscripts to an agent that works for a long stretch. Its developer leaves a browser tab refreshing a status screen so that editors know when a job has stopped or finished. He would rather the platform call his server when something important changes.

Webhooks in Claude Managed Agents do this. A session is a long-running interaction with an agent, and webhooks announce major state changes in sessions and related resources, such as agents and deployments, with no polling. They are not the channel for moment-to-moment exchange: most real-time interaction with a session goes through its SSE event stream. He registers an HTTPS endpoint on the Webhooks page of the Claude Console and picks the event types it receives. The feature is in beta, under the beta header `managed-agents-2026-04-01`, on the Claude API and Claude Platform on AWS.